# Troubleshooting: a built-in Claude Code tool isn't in my session

Several built-in tools of Claude Code depend on the operating system, the session type, a feature setting or the version. Find the missing tool below.

**`Glob` or `Grep` is missing.** These tools find files by pattern and search file contents for patterns, respectively. They are absent by default on macOS, Linux and WSL, so their absence there is normal.

**`ListAgents` is missing.** This tool backs the `/list-agents` command and lists the agents and sessions that Claude can message with `SendMessage`. It appears only in sessions where cross-session messaging is enabled, so check whether yours has it on.

**`ListConnectors` is missing.** Only cloud sessions have this tool, which lists installed claude.ai connectors.

**`ListPlugins` or `ListSkills` is missing.** The first lists the plugins enabled for your claude.ai account, and the second lists the enabled skills. They share the same availability: each needs a cloud session or the desktop app, and neither is offered on third-party providers.

**`CodeHost` is missing.** This tool posts a comment, resolves a thread, or re-runs a failed GitLab or Azure DevOps check, and it does so under your name. Check four things:

- Claude Code is v2.1.348 or later.
- A `/ship` or `/steward` watch is in progress.
- The host is GitLab, Bitbucket or Azure DevOps.
- The watch isn't a limited watch, which is excluded.